**Walk me through the first moments of a request with deferred tools. What can Claude see before it has searched for anything?**

Only two kinds of things: the tool search tool itself and any tools you left non-deferred. Tools marked `defer_loading: true` are not in Claude's context at that point, even though their definitions were sent in the `tools` array.

From there, on Claude 4.5 and later models, the flow is driven by need. When Claude requires a tool it doesn't have, it runs a search with the tool search tool. The API returns the matches and expands them into full definitions. Claude then selects from the discovered tools and calls the ones that fit the task.